**Q: I've run our enforcement program for years and can explain it from memory. Why does the ip-legal setup still want my templates and playbooks?**

Because the setup treats your answers and your documents as two different kinds of evidence. The cold-start-interview skill in the ip-legal plugin of Anthropic's claude-for-legal repository tells Claude not to skip the practice documents, which include things like a portfolio list, brand guidelines, cease-and-desist templates, an enforcement playbook and an open source policy.

Its reasoning is stated this way: "The interview tells you what they think their posture is. The documents tell you what it actually is. Both matter." A lawyer's description captures the posture as they believe it to be, while the documents show the actual posture, and the skill wants both.